Suppose a company with dozens of employees signs up for your product, which calls the Claude API on their behalf. All of those employees' requests should be attributed to the same customer, because the company is the end customer. You therefore create a single record for it and attach that record's ID regardless of which employee a request serves. The record is the company's user profile, and the rule is one per end customer.